One verbatim quotation is all the space that an academic standard's full wording gets when Claude adapts a lesson into tiers with Anthropic's differentiation skill. Later mentions, for instance when grounding prerequisites or pointing to forward connections, use a shorter form: the standard's code followed by a gist no longer than ten words. Re-pasting the complete text is ruled out. The skill that sets this limit is `k12-lesson-differentiation` in the k12-teacher-skills repository.